**I write Go, my colleague writes C#, and we keep mixing up how "MCP" is capitalized in field names. Cheat sheet?**

The casing does differ between SDKs for the Claude Managed Agents MCP connector (beta), which attaches Model Context Protocol servers to an agent.

| Field | Java, PHP | C# | Go |
| --- | --- | --- | --- |
| `mcp_servers` | `mcpServers` | `McpServers` | `MCPServers` |
| `mcp_server_name` | `mcpServerName` | `McpServerName` | `MCPServerName` |
| `url` | `url` | `Url` | `URL` |

Go writes the acronyms fully in capitals, while C# capitalizes only their first letter. The first field is the array of server declarations on the agent, the second links an `mcp_toolset` to a server's name, and the third is the server's endpoint. Python uses `mcp_servers`, `mcp_server_name` and `url`.